# Design note: a tool that syncs service account roles across Claude API workspaces

**Goal.** An internal tool reads a list of desired roles and applies each one with the Claude API's Update Service Account Workspace Member endpoint, using an `org:admin` OAuth access token rather than an Admin API key, which the endpoint does not accept.

**Writes are replacements.** The request body holds `workspace_role`, of type `NoBillingWorkspaceRole`, which names the service account's new role in the workspace. That role takes the place of the current one. The tool therefore sends the desired role directly and has no merge step.

```json
{
  "workspace_role": "workspace_developer"
}
```

**Memberships take two routes.** Only an explicit membership can be changed through the update endpoint. A service account's implicit membership in the default workspace is outside its reach. For that case the tool sets the role by adding the account explicitly with `POST /workspaces/{workspace_id}/service_accounts`.

**Recording success.** An HTTP 200 response contains a `ServiceAccountWorkspaceMember` object. A sample response shows six fields, and the tool logs all of them: `created_by_actor_id`, the boolean `implicit`, `service_account_id`, `type` (with the value `"service_account_workspace_member"`), `workspace_id` and `workspace_role`.

**Recording failure.** The tool stores the HTTP status together with `error.details.error_code` from the response body. That field is where the code `sandbox_egress_restricted` appears, paired with status 403. Since the general HTTP errors of the Claude API can also come back from this endpoint, the handler has a default branch for every status and code it does not recognize.